A rooftop-solar quoting tool is being wired up so that Claude Platform streams telemetry to the team's observability server. The setup asks for a label, the server's addresses, and headers to send along. Because the company brought its own encryption key, the developer assumes these entries will be locked with it.

They won't be. What she is configuring is an OpenTelemetry destination, and its settings, including the name, endpoint URLs, and request headers, are encrypted with Anthropic's key even when customer-managed encryption keys (CMEK) are in use. The feature itself stays available.

She should fill in the fields knowing that her company's key doesn't cover them. Request header values have one more property: they are write-only and never returned in API responses, so she needs her own copy of any value she'll want later.